# Design note: organizing a Claude Code mod across files and plugins

A Claude Code mod (v2.1.287 or later) starts from one entry file, the hooks module, and can grow beyond it. Claude Code analyzes the module's source statically when loading it, and that shapes how code can be shared.

**Helpers live inside the plugin directory.** A mod imports only its own files, by relative path. The single bare import permitted is `claude-code`, which supplies types and a few helpers. Any other package name, or a path that leaves the plugin directory, breaks the rule.

**All files are ES modules.** Imports are `import` declarations at the top of the file, and `require` is not used. This JavaScript pair follows both rules:

```javascript
// hooks/format.js
export function format(count) {
  return 'Claude has made ' + count + ' tool calls since this mod loaded'
}
```

```javascript
// hooks/register.js (excerpt: the hooks that add /tally and count calls are omitted)
import { format } from './format.js'

let calls = 0

export function register(on) {
  on('command.run', { command: 'tally' }, async () => {
    return { text: format(calls) }
  })
}
```

**Lazy loading is not an option.** Loading `format.js` on demand with `import()` fails with `a dynamic import(); a hooks module imports its own files with an import declaration`.

**Other plugins contribute through the mods API.** A plugin can add to `$`, the API object that hooks receive. When a mod's `plugin.json` lists plugins under `dependencies`, the generated `.claude-plugin/types/` directory holds one directory per listed plugin, named for it. The `index.d.ts` inside declares what that plugin adds to the mods API. Claude Code writes the types directory when it loads the mod from `--plugin-dir` in an interactive session, or loads a mod that Claude wrote for the user.